# How to release a change to an MCP extension

These steps follow SEP-2133 (Extensions, Final, created 2025-01-21), the proposal that defined optional extensions to the Model Context Protocol (MCP). It records the design as accepted, so check the current MCP specification for requirements that changed afterward.

**1. Plan the release on the extension's own schedule.** An extension is versioned separately from the core protocol. It is an optional addition, so the two version lines need no link, and the separation allows faster iteration.

**2. Check compatibility in two directions.** An extension MUST consider and account for backwards compatibility in its design, both across core protocol versions and across versions of the extension itself.

**3. Decide whether the change is breaking.** Minor updates, bug fixes and non-breaking enhancements need no new SEP and are managed by the extension repository maintainers. A breaking change MUST use a new extension identifier, the `{vendor-prefix}/{extension-name}` string that names the extension. The identifier is the key in the `extensions` map that clients and servers advertise in their capabilities, and the empty settings objects below are only illustrative. Before a breaking change, the entry looks like this:

```json
{
  "extensions": {
    "io.modelcontextprotocol/oauth-client-credentials": {}
  }
}
```

The breaking revision is advertised under its new name:

```json
{
  "extensions": {
    "io.modelcontextprotocol/oauth-client-credentials-v2": {}
  }
}
```

**4. Write down the stability promise.** An extension SHOULD document its approach to backwards compatibility and stability. One option is the label "experimental", which an extension MAY advertise to tell implementers that it may break without notice.